The top of a TypeScript file reveals which style of Claude tool it defines for the Anthropic SDK's beta tool runner, the helper that automates the tool-use loop. Either style takes the client as the default import of `@anthropic-ai/sdk`. A file with Zod schemas (Zod 3.25.0 or higher) also imports `z` and pulls `betaZodTool` from the `zod` helper path:

```typescript
import Anthropic from "@anthropic-ai/sdk";
import { betaZodTool } from "@anthropic-ai/sdk/helpers/beta/zod";
import { z } from "zod";
```

A file with JSON Schema definitions pulls `betaTool` from the `json-schema` path:

```typescript
import Anthropic from "@anthropic-ai/sdk";
import { betaTool } from "@anthropic-ai/sdk/helpers/beta/json-schema";
```